A chief financial officer reviewing vendor costs asks whether the company can drop the outside firm that handles state filings for its many subsidiaries, now that the legal team keeps a deadline tracker with Claude.

The entity-compliance skill in Anthropic's claude-for-legal corporate-legal plugin says it does not replace a registered agent service for companies with complex multi-entity structures. Its stated reason is that CT Corp, National Registered Agents and similar services have dedicated compliance teams and direct state relationships.

The skill describes two situations it is best suited for: smaller organizations without agent support, and use as a lightweight layer on top of agent data for organizations that do have support. The CFO's company fits the second. There, the team can upload the agent's compliance report with `/corporate-legal:entity-compliance --update --from-report` so that the tracker organizes the agent's data.